Claude Tag (beta) works like a shared teammate in every deal channel of a sales team, according to Anthropic's Claude for sales page. Users tag @Claude to catch up on where deals stand, pull what the customer asked for on the last call, or draft mutual action plans. Sellers and managers work from the same context. Bigger jobs, like a quarterly business review, run in the background and can be shared in a thread.